**Q: Got a `session.error` in Managed Agents with retry status "retrying". Should I resend my message myself?**

No, wait. In the Claude API's Managed Agents beta, a `retry_status` of this form means the server is already retrying automatically:

```json
"retry_status": { "type": "retrying" }
```

Expect possible repeats. The same error type may fire again as `retrying`, so several such events in a row don't call for action from your side. If the retry budget runs out, the error fires once more with `retry_status` type `exhausted`. That later status marks the turn as dead, and at that point the client may send a new prompt. Until then, the client's job is to wait.